Given an ID like `sesn_011CZkZAtmR3yMPDzynEDxu7`, `ant beta:sessions connect` joins a Claude Managed Agents session that has already been created. Anthropic's `ant` CLI displays the transcript so far and then keeps up with new activity as it occurs. You can intervene by sending a message, interrupting the agent, or allowing or denying a tool call that awaits approval. The exception is a session that is archived or `terminated`, which opens read-only.

```sh
ant beta:sessions connect sesn_011CZkZAtmR3yMPDzynEDxu7
```